A university runs several Claude organizations under one parent, one for each faculty. A systems analyst wrote a loop that queries every faculty to collect the email domains that the university has proven it owns, and with the engineering faculty's key she gets nothing back.

The loop is unnecessary, and the key is the likely problem. In the Compliance API, GET `/v1/compliance/organizations/{organization_id}/settings` returns a `verified_domains` setting that lists the domains verified for the organization's parent organization. The list is the same for every organization under that parent, so one request is enough.

`verified_domains` is returned only to API keys that are not restricted to a single organization. A key limited to the engineering faculty never receives it, so its absence says nothing about which domains are verified. The requested organization must also belong to the API key's organization hierarchy; otherwise the endpoint returns 404.